**A newsroom agent with two sets of house rules**

A local newspaper is building a copy desk agent on Managed Agents. Its headline guidelines are a finished package that rarely changes. Its election-night checklist is edited constantly by staff in a GitHub repository. The developer wonders how each should reach the agent without being pasted into a prompt.

Both belong in Agent Skills, reusable packages of instructions, metadata, and optional resources. Managed Agents accepts Skills by two routes:

* Attach the skills in the agent's `skills` array.
* Load the skills from a GitHub repository that is mounted on the session.

The headline guidelines suit the `skills` array, while the checklist can load from the repository where it already lives, once that repository is mounted on the session. Usage differs by product: `container.skills` is how the Messages API lists Skills, and it is not one of the two Managed Agents routes.